**Q: Our codebase is clean and security-hardened. What else do big institutional customers want from us technically?**

According to Anthropic's Founder's Playbook, they want what surrounds the code. The guide says technical challenges in the first three startup stages centered on the codebase, while at the Scale stage the challenge becomes everything built around it: support infrastructure, documentation and reliability guarantees that signal maturity. Larger-scale customers and institutional buyers signing multi-year contracts want these before they sign, and they hold the company to them afterward. The guide notes that the AI infrastructure that got the startup this far also helps it build dedicated support functions with defined response times, along with documentation a new customer's engineering team can use.